A fallback value of `"unknown"` keeps error handling safe when an error event comes without its `error` field. In Python SDK code for Claude Managed Agents (beta), the check precedes any access to the message:

```python
for event in stream:
    if event.type == "session.error":
        error_message = event.error.message if event.error else "unknown"
        print(f"\n[Error: {error_message}]")
        break
```

Here `stream` is the open session event stream. After printing, the `break` ends consumption of it. The event type being matched, `session.error`, is how a session reports errors to the client.